**Checking what limits apply to one team**

Before a product launch, Hollis, an engineering manager at an education startup, wants to see how much traffic the tutoring team's workspace is allowed on the Claude API. Hollis has the workspace's ID and would like to read the answer with a script.

The List Workspace Rate Limits endpoint does this job. It lists the rate limits of a single workspace:

```
GET /v1/organizations/workspaces/{workspace_id}/rate_limits
```

Hollis replaces `{workspace_id}` with the tutoring workspace's ID and sends a `GET` request. Because the path names one workspace, checking a second team's workspace means a second call with that workspace's ID. Changing a limit is a different operation, Set Workspace Rate Limits, which uses `POST` on a longer path ending in `/rate_limits/{rate_limit_id}`.